# How to add a missing domain to a company data skill with data-context-extractor

The data-context-extractor skill ships in the data plugin of Anthropic's anthropics/knowledge-work-plugins repository. It extracts company-specific data knowledge from analysts and generates a tailored data analysis skill. Its Iteration Mode improves a skill that already exists. After Claude has loaded that skill (Step 1) and identified the gap (Step 2), the instructions continue as follows.

**Step 3: Targeted Discovery**

1. Find the tables in the identified domain with the `~~data warehouse` schema tools. `~~data warehouse` is the skill's name for the query and schema tools that connect to the warehouse.
2. Put three domain-specific questions to the analyst, with the real domain name in place of the bracketed word:
   - "What tables are used for [domain] analysis?"
   - "What are the key metrics for [domain]?"
   - "Any special filters or gotchas for [domain] data?"
3. Create `references/[domain].md`, using the domain template.

**Step 4: Update and Repackage**

1. Add the new reference file to the skill.
2. Edit the "Knowledge Base Navigation" section of SKILL.md so that it includes the new domain.
3. Repackage the skill.
4. Present the updated skill to the user.

**Before handing it over**

The skill's Quality Checklist is a list of items that Claude is told to verify before delivering a generated skill. Two of them concern SKILL.md itself. The file must have complete frontmatter, meaning the header block with a name and a description. Reference files must also be linked from the navigation section of SKILL.md, which is the same part of the file that Step 4 updates when a domain is added.